A spend figure of `"0"` in an effective spend limit row has two possible meanings: no spend yet, or a spend reading that is temporarily unavailable. Fractional values such as `"12050.5"` are also normal, because metered usage is not rounded to whole cents and up to three decimal places may appear. Both behaviors belong to `period_to_date_spend`, the non-negative decimal string with which `GET /v1/organizations/spend_limits/effective` (a beta Claude API endpoint, Claude Enterprise only) reports current-period spend in the minor unit of `currency`, cents for USD.